**Q: Do I have to add an SSH key to my CI runner before Claude Code can install plugins from a GitHub `owner/repo` source?**

You can switch the protocol instead. With `CLAUDE_CODE_PLUGIN_PREFER_HTTPS` set to `1`, Claude Code clones GitHub `owner/repo` shorthand sources over HTTPS instead of SSH:

```bash
export CLAUDE_CODE_PLUGIN_PREFER_HTTPS=1
claude
```

The environment variable applies to plugin install and update, and to `/plugin marketplace add` and `/plugin marketplace update`. It is useful in CI runners, in containers, and in any other environment that has no SSH key configured for `github.com`. Set it before launching `claude`, or add it under the `env` key in `settings.json` so it applies to every run.